**Side-by-side reference: defining and running a typed tool in Go and Java**

The tool runner, a beta feature of Claude's SDKs, handles the agentic loop, which is the cycle of request, tool call and tool result. Go and Java both give the tool a typed input, but they wire it up differently.

| Step | Go SDK | Java SDK |
|---|---|---|
| Define the tool | `toolrunner.NewBetaToolFromJSONSchema(name, description, handler)` | `BetaRunnableTool.of(SearchDocuments.class, input -> ...)` |
| Describe it | The description is an argument | `@JsonClassDescription` on the class, `@JsonPropertyDescription` on fields |
| Register it | First argument of `NewToolRunner` | `.addTool(...)` in `MessageCreateParams` |
| Create the runner | `client.Beta.Messages.NewToolRunner(...)` | `client.beta().messages().toolRunner(...)` |
| Run it | `runner.RunToCompletion(ctx)` | `for (BetaMessage message : runner)` |

**Go details.** The definition call returns two values, the tool and an error. The handler's signature is `func(ctx context.Context, input SearchDocumentsInput) (anthropic.BetaToolResultBlockParamContentUnion, error)`, where `SearchDocumentsInput` is your own type. With the resulting tool stored in `searchDocuments`, the runner looks like this, and `RunToCompletion` yields the final message together with an error:

```go
runner := client.Beta.Messages.NewToolRunner(
	[]anthropic.BetaTool{searchDocuments},
	anthropic.BetaToolRunnerParams{
		BetaMessageNewParams: anthropic.BetaMessageNewParams{
			Model:     anthropic.ModelClaudeOpus5_6,
			MaxTokens: 1024,
			Messages: []anthropic.BetaMessageParam{
				anthropic.NewBetaUserMessage(anthropic.NewBetaTextBlock("Find the onboarding guide")),
			},
		},
	},
)
finalMessage, err := runner.RunToCompletion(ctx)
```

**Java details.** The runner has the type `BetaToolRunner`, and iterating it produces `BetaMessage` values. When the lambda's output should be eligible for prompt caching, it returns a list of blocks with an ephemeral cache marker on the text block, where `largeResult` is the string the tool produced:

```java
return BetaToolResultBlockParam.Content.ofBlocks(List.of(
    BetaToolResultBlockParam.Content.Block.ofText(
        BetaTextBlockParam.builder()
            .text(largeResult)
            .cacheControl(BetaCacheControlEphemeral.builder().build())
            .build())));
```

The marker sits on the inner block because the Java runner does not currently support it on the outer `tool_result` block.